**Seeing why the CLI child process failed**

An exit code alone was what a failed CLI child process reported in the Claude Agent SDK for TypeScript before release 0.3.211, which left the real cause unstated. That release surfaced the cause by adding what the CLI wrote to stderr. A developer diagnosing such a failure finds the stderr output inside the SDK's process-exit error.